Priya manages operations at a small bike rental shop. She has been describing a reservation app to Claude and watching it take shape in a preview. Now her business partner asks whether the finished app can be put into service, and whether that is possible for everyone who uses the tool.

The tool is Exotool, a plugin in the Claude plugin marketplace for building full-stack Progressive Web Apps (PWAs) by description. Its listing attaches a condition to this step: the complete code can be deployed on plans that include deployment. Exotool compiles Claude's design into device-side code and server-side code, and every save updates a live preview, but deploying the complete code depends on the plan.

Before promising her partner a launch, Priya needs to confirm that her plan is one that includes deployment.